On Docker Compose, stopping an old Claude Enterprise MCP tunnel marked "This is a beta tunnel" takes one command and one schedule change. In the old install's directory, run:

```bash
docker compose down
```

Then remove that install's renewal job from the host's schedule. The directory matters: run from the `mcp-tunnel-3` directory, the command acts on the new install. Do both actions for each install of the old tunnel.